Chat in Claude Desktop, when connected to Claude for Government, has a limit on imported projects: Claude can't read a folder that the import put on a project until you add that folder to the project again. For project files that arrived in a zip file exported from another computer, add the folder again and then start a new chat to use them.